An orchestra's ticketing agent is moving from Claude Opus 4.6 to Claude Opus 5.5, and its developer wonders whether the box-office machine's 1920x1080 captures still need shrinking.

Screenshots for Claude's computer use tool fall under one of two image limit tiers:

| Models | Long edge | Total |
| --- | --- | --- |
| Claude Opus 4.7 and later, including every model that supports `computer_toolset_20260801` | 2,576 pixels | 4,784 visual tokens (about 3.75 megapixels) |
| Earlier models | 1,568 pixels | About 1.15 megapixels |

On Claude Opus 4.6, a 1920x1080 image (about 2.07 megapixels) breaks both limits and must be resized. On Claude Opus 5.5 it fits: visual tokens are `⌈width / 28⌉ × ⌈height / 28⌉`, giving 69 × 39 = 2,691. The move also changes the tool version. Claude Opus 4.6 uses `computer_20251124`, which requires a beta header, while Claude Opus 5.5 on the Claude API accepts only `computer_toolset_20260801`.